**App is registered in our identity provider. What goes in the self-hosted Claude Managed Agents server config so devs can log in from a terminal?**

Two fields, `login_client_id` and `login_scopes`. Put them in the issuer entry, which is the item under `auth.issuers` in the settings file that describes your identity provider:

```yaml
auth:
  issuers:
    - name: okta
      issuer_url: https://login.example.com/oauth2/default
      audiences: [api://cma-server]
      roles:
        - group: cma-admins
          role: admin
        - group: "eng-*"
          role: developer
      login_client_id: 0oa1b2c3d4e5f6g7h8i9
      login_scopes: [openid, cma-server.access]
```

The values shown are examples, so substitute the ones for your own application. After saving the file, restart your servers. These sample `roles` entries aren't safe with a provider that signs tokens for all its customers under one issuer URL, such as Google or GitHub Actions.